**Am I right that litigation-legal setup isn't supposed to pull anything from my home-directory CLAUDE.md or my past chats?**

You're right. The plugin's `/cold-start-interview` skill tells Claude to build the practice profile only from your typed answers and the documents you upload during the interview. It says not to read `~/CLAUDE.md` or pull practice facts from ambient context, and its fresh-profile note states that setup does not read your personal Claude history or other conversations. If something relevant is already visible in the current conversation, for example a company or matter you mentioned earlier, Claude is instructed to ask before using it. The note ends: "Nothing personal gets folded into your practice configuration unless you type it or approve it."